**Do arrows and chevrons each get their own XML tag in PowerPoint? I assumed there was something like a chevron element.**

They don't. A chevron and a down arrow are both ordinary `<p:sp>` shapes, and their form comes from the `prst` attribute of a preset geometry element:

```xml
<a:prstGeom prst="chevron">
  <a:avLst/>
</a:prstGeom>
```

The PowerPoint XML Reference in the Pitch Agent plugin's pitch-deck skill (anthropics/financial-services) uses `prst="downArrow"` for a down arrow and `prst="chevron"` for a chevron. Rectangles, text boxes and pictures all take `prst="rect"`, while a straight connector takes `prst="line"`. The skill offers these patterns for modifying existing elements and leaves initial shape creation to python-pptx.